Four setup steps stand between a team and a working launch scan: pointing the MCP connectors at the team's tracker, loading the risk calibration, setting the cadence, and configuring the memo's destination. Without them the agent will not run out of the box, which is what Anthropic's README means by calling it a cookbook rather than a product. The template in question is Launch Radar in anthropics/claude-for-legal, the Managed Agent version, deployed through `POST /v1/agents`, of the Claude Code plugin agent `launch-watcher`, with which it shares its source.